Changing the colors of Claude Code's own interface through an environment variable has to happen in the shell, before the `claude` command runs. Putting the variable in a settings file's `env` block won't do it, because from there the color variables are passed to subprocesses and nowhere else. This limit applies to both `NO_COLOR` and `FORCE_COLOR`.